# Decision guide: notifications, polling, or both for an MCP tool list

A Model Context Protocol (MCP) client on protocol version 2026-07-28 has two ways to find out that a server's tools have changed. Polling means sending `tools/list` again to see the current tools. A notification is a message in which the server reports a change in real time without being polled for it, which keeps the client synchronized and responsive.

**What does the notification cover?** After it acknowledges a subscription, the server delivers `notifications/tools/list_changed` on the subscription stream when its available tools change. Examples are new functionality becoming available, modifications to existing tools, and tools becoming temporarily unavailable.

**When is it available?** Two conditions must both hold. The server must have declared `"listChanged": true` in its tools capability, and the client must have requested `"toolsListChanged": true` in the filter of its `subscriptions/listen` request.

| Situation | What the client does |
|---|---|
| The server did not declare `"listChanged": true` | It polls, because this server does not offer the notification. |
| The server declared it, but the client did not request `"toolsListChanged": true` | It polls, or it subscribes, because the notification is not sent without that request. |
| Both conditions hold | It listens for notifications and also polls. |

**Why keep polling after subscribing?** Delivery is best effort. A notification might not be sent, or might not be received, and this is particularly so across transport reconnects. Clients should also rely on polling to preserve the freshness of results. A subscribed client is told when updates occur and can poll less often, but the subscription is not a complete replacement for polling.